Was it a wrong ID, or is the whole beta Claude Tag API unreachable? A codeless `404` doesn't say, but a request containing no IDs can't fail because of one. If such a request succeeds with `200`, correct the IDs in the original path, query, or body: one is unknown, isn't your organization's, or names an Enterprise Grid workspace not yet set up. A second `404` points to an absent beta header or an API that isn't enabled (it's for Claude Enterprise only). Other statuses need fixing first. The request to send is listing your workspaces, unfiltered, with identical key and headers.